`edit-email-html` is a skill in the Email Design & Copy - Automations.app plugin from the Claude marketplace, and it works on material that already exists. It can revise an existing HTML email, or it can convert a design, copy or mockup that the user owns into inbox-safe HTML. In both cases it preserves approved copy, brand elements and campaign requirements.